To allow or deny paused tool calls in Claude Managed Agents (beta) without answering any call twice, a Python client needs a decision function and a set of handled IDs. The function, `approve()`, is the developer's own code: it consults a person or a rule and denies if nobody is attending. For every tool-use event in the stream loop, the verdict goes out as a `user.tool_confirmation`:

```python
if event.evaluated_permission == "ask" and event.id not in confirmed:
    confirmation = {
        "type": "user.tool_confirmation",
        "tool_use_id": event.id,
        "result": "allow" if approve(event) else "deny",
    }
    client.beta.sessions.events.send(session.id, events=[confirmation])
    confirmed.add(event.id)
```